"Adds no cost" is a label used in the claude-api skill's `/claude-api latency-optimize` workflow, and it describes dollars only. It makes no statement about the answers that a Claude API application produces. A change carrying the label still cannot be treated as free, safe or unable to change answers until the project's eval, its check of answer quality, says so. The label therefore never replaces the quality check on a latency change.